# Working Close to HTTP With the `anthropic` Python SDK 1.x

Most calls through the `anthropic` Python SDK never touch HTTP details. Code that configures the connection, sets headers, sends bytes or reads raw responses does, and version 1.x changes all four areas.

The connection layer moved from `httpx` to its maintained fork, `httpx2`. An `httpx` object that enters or leaves the SDK must therefore come from `httpx2`, whether it is a custom transport, an auth flow or an event hook. The names `Transport`, `AsyncTransport` and `ProxiesTypes` are replaced by their `httpx2` names.

Headers are now merged without regard to case across `default_headers`, `extra_headers`, `with_options(default_headers=...)` and `ANTHROPIC_CUSTOM_HEADERS`. A later entry overwrites an earlier one with the same name, so code that used two casings to send two lines must send one comma-joined value. Header values of type `bytes` raise an error and need `.decode()`.

Raw bytes in a request, once passed as `body=bytes`, go through `content=`.

Responses obtained through `.with_raw_response` expose their body through methods. In both sync and async code, `.text` becomes `.text()` and `.content` becomes `.read()`. Async code must also await `parse()`, `json()`, `text()` and `read()`:

```python
# `response` came from .with_raw_response
data = response.read()          # sync client
data = await response.read()    # async client
```

Annotations naming `LegacyAPIResponse` have to be replaced as well.

One further request option breaks on 1.x, although it concerns conversation handling more than transport: `compaction_control` gives way to server-side compaction.